**Does an InputExamples entry hold an input/output pair?**

*Coming from few-shot prompting, I started writing `{"input": ..., "output": ...}` for each example on my Go tool for the Claude API. Right shape?*

No. Each entry of `InputExamples` on `anthropic.ToolParam` is a `map[string]any` holding one example input, keyed the way the tool's own arguments are keyed. For a tool whose schema defines a string `order_id` property, an entry is `{"order_id": "A-1001"}`. The field's type is `[]map[string]any`, so another example is another map:

```go
InputSchema: anthropic.ToolInputSchemaParam{
    Properties: map[string]any{"order_id": map[string]any{"type": "string"}},
    Required:   []string{"order_id"},
},
InputExamples: []map[string]any{
    {"order_id": "A-1001"},
    {"order_id": "B-2047"},
},
```

`InputExamples` is a plain field in the Go SDK, with no beta namespace or header.